The Complete Wrapper Checklist in the Zoom plugin's UI Integration Guide for Zoom Video SDK Windows is meant for wrapping any native C++ library. Four of its items cover project setup and object lifetime. The project is a C++/CLI Class Library with `/clr` enabled, headers avoid native includes, cleanup pairs a destructor with a finalizer, and deletion reverses creation order.

```
[ ] Project: C++/CLI Class Library with /clr enabled
[ ] Headers: Native includes in .cpp only, void* in .h
[ ] Lifecycle: Destructor (~) + Finalizer (!) pattern
[ ] Cleanup: Delete native objects in reverse order of creation
```